Failed messages parked in a dead letter queue (DLQ) need a route back into processing. In the example architecture for high-volume meeting creation that ships with the Zoom plugin (anthropics/knowledge-work-plugins), a worker takes a batch of at most 100 and handles each in two ordered steps: move it back stamped with `replayedAt`, then acknowledge it.

```ts
const failed = await dlq.receiveBatch(100);
for (const msg of failed) {
  await dlq.moveBack(topic, { ...msg, replayedAt: Date.now() });
  await dlq.ack(msg);
}
```

Unless the caller passes another value, `topic` is `'meeting.create.delayed'`. This worker function is called `replayDlq`.